# Reference card: what each `resumption_` error says about your token

When the Claude API can't resume a turn under Resumable Messages (beta), the caller gets an error and the turn isn't restarted. These errors are 400 `invalid_request_error` responses. In Python, with the parsed response in `body`, the code is here:

```python
code = body["error"]["details"]["error_code"]
```

A message thread request can return a `thread_` code instead, and those codes have separate fixes.

**Repair the request and keep the token.** `resumption_request_changed` reports that a field, beta header, user profile or block doesn't match what the token allows, or that `max_tokens` is set too low. Reordered keys can be enough to count. Fix the mismatch and resend with the same token.

**Repair the token string.** `resumption_token_invalid` reports a malformed token or one that Anthropic never issued. Send the token unchanged.

**Check the scope first.** `resumption_token_unusable` covers an expired token, a request outside the token's scope, and a token that the API can't use. Resend an out-of-scope request from inside the scope. In the other cases, continue without a token.

**Supply the missing token.** `resumption_token_required` appears when a tokenless request's `messages` ends in a server tool call, a server tool result or an incomplete `thinking` block. On a message thread, it also appears when a continue request from a paused response has empty `messages` and no token. Send the token, or continue without one if you have none.

**Leave out `resumption`.** The same `resumption_token_required` code appears when a fallback credit token is sent with no resumption token. That credit token came from a request without Resumable Messages, so the retry must omit `resumption` as well.